**How do I send a Bedrock bearer token in a raw HTTP or cURL request to Claude?**

*My cURL command for Claude in Amazon Bedrock uses `--aws-sigv4`. Do I just add the token on top of that?*

No, the token replaces signing. In a direct HTTP request to Claude in Amazon Bedrock on the `bedrock-mantle` endpoint, pass the bearer token (an Amazon Bedrock API key) in either of these headers:

```
x-api-key: <token>
```

```
Authorization: Bearer <token>
```

Then remove the pieces that belong to request signing. Those include the `x-amz-security-token` header and, in cURL, the `--aws-sigv4` and `-u` options. With the token in one of those headers, individual requests no longer need to be signed with AWS credentials.